**What are my options when a field typed as a string in the Anthropic Java SDK shows up as something else, and I'd still like to use the data?**

Go through the property's `JsonField`, the raw JSON value returned by its underscore-prefixed method. For a value that isn't the documented type, `asUnknown()` gives you access to it, and `convert(...)` tries to deserialize it into a class you name:

```java
import com.anthropic.core.JsonField;
import java.util.Optional;

JsonField<String> id = client.messages().create(params)._id();

Optional<MyClass> myObject = id.asUnknown().map(value -> value.convert(MyClass.class));
```

`MyClass` stands for your own custom type, and the result comes back as an `Optional<MyClass>`. Handle the absent and literal-null cases first with `isMissing()` and `isNull()`.